**Worked example: a monthly review with TikTok Ads Skills by PaidSync.ai**

Suppose an advertiser wants to know how last month's TikTok campaigns performed and whether any ads are tiring. The TikTok Ads Skills by PaidSync.ai plugin, from the Claude marketplace, has a skill for each question.

*Choosing the data.* The plugin can work from the advertiser's TikTok Ads Manager exports, or live through its bundled connector, which is named Paidsync and connects to `mcp.paidsync.ai`. According to the plugin's listing, the skills ask for approval before any change.

*Writing up the month.* The advertiser starts with `tiktok-results-recap`. A month is one of the spans it handles, along with a week or any two periods. The plain recap it writes covers cost, conversions, cost per result and return, each set against target and against the previous period, and it explains what moved and why.

*Looking for worn-out ads.* Imagine the recap shows cost per result rising. The advertiser turns to `tiktok-creative-fatigue`, which finds ads that are wearing out by comparing each ad's first half with its second. The comparison uses CPM (cost per thousand impressions), CTR (destination), meaning the click-through rate, frequency and cost per result.

*Revisiting the data choice.* One measure is tied to exports. The listing says that the fatigue skill compares hook rate, based on 2-second and 6-second views, from exports. An advertiser who wants hook rate in the first-half and second-half comparison should therefore supply TikTok Ads Manager exports for that step.